**Linting and type checking after each edit**

During a run that nobody is watching, lint errors and type errors are best checked each time Claude Code edits the code, without anyone having to request it. Wiring the linter and type checker into a hook achieves this, and exiting with `exit 2` on a failure sends the problem back to Claude to fix. The hook to use for checks that follow every edit is the post-tool-use hook.